When a skill was last changed, and when it first came into existence, can both be read with the Anthropic Terraform provider. The times are ISO 8601 timestamp strings, found in `updated_at` and `created_at` respectively on the `anthropic_beta_skill` data source. Four other read-only attributes complete the set that this data source returns: `id`, `display_name`, `latest_version_id` and `source`.

```terraform
data "anthropic_beta_skill" "mine" {
  find_one_by = {
    source = "custom"
  }
}

output "last_updated" {
  value = data.anthropic_beta_skill.mine.updated_at
}
```